**Someone told me to add a nightly "catch-up" pass for attestation events. Is that new code, and what does it need to log?**

It's the same code with one value changed. Once a day, run your Security posture read loop against the Compliance API Activity Feed with `created_at.gte` set 15 days back in place of the usual 4 hours. Filters, paging and deduplication on `id` work as in the frequent runs.

The wider window also reads an activity that becomes queryable up to 14 days after its `created_at`, well beyond the 4-hour window. For state, record the start time of each daily re-read that completes. That timestamp later determines the window after a missed day and when stored IDs may be deleted.